**We upgraded our self-hosted Claude Managed Agents server and only one workflow run happened, and it failed. We can still roll back to the old release on the same database, right?**

Not if the old release predates dynamic workflows, the beta feature in which agent-written scripts run in the background as workflow runs. Once the first run has happened, such releases can't start on your database. A failed run counts the same as a successful one.

To return to one of those releases, you must restore a backup taken before that first run, and every change made since then is lost. On servers that haven't had a run yet, turning off dynamic workflows prevents the first one. They are on by default.